Eligibility is the filter applied before a measured latency search on a Claude API workload chooses its results. It is judged on a configuration (model, effort and thinking) together with the combination of changes it carries. Three conditions must all hold: the configuration clears the quality bar, it holds any limit on the second wait (a latency measure besides the chosen one), and it sits within the cost limit per task.